A family-history service has one saved specialist per national archive, 23 in all, and wants its lead agent to delegate to any of them. Separately, it often needs several census lookups running at once.

Claude Managed Agents (beta) caps each `predefined_agents` list in the `multiagent` block at 20 unique agents. So 23 specialists won't fit under `subagents`; some need merging. The list under `workflows`, which names agents that background workflow runs can use, has its own allowance of 20. The lists are separate, and an agent in one isn't added to the other.

Parallel lookups don't consume extra slots. The cap counts unique agents, and the lead can call multiple copies of a single subagent. One census specialist is listed once, and its copies are bounded by the session's thread limit. The `multiagent_20261001` type that provides these lists isn't offered on Amazon Bedrock.